The solo general counsel of a holding company is weighing three acquisitions: a firm that sells to the government, a property portfolio and a regulated financial business. He wants to know what to ask beyond the usual contract terms in each case.

Anthropic's claude-for-legal repository addresses this in the corporate-legal plugin's tabular-review skill. Its M&A diligence column reference suggests additions to the "M&A Diligence — Standard" schema by deal type:

- For government contractors, it suggests novation consent requirements, flow-down clauses, security clearance and FAR/DFARS citations.
- For real estate, it suggests renewal options, rent escalation, CAM provisions, subordination and estoppel requirements.
- For regulated financial targets, it suggests regulatory approval conditions, capital requirements and FINRA/SEC filing triggers.

He starts each review from the standard buy-side columns and adds the group that matches the target, since the schema is meant to be extended or cut for each deal.